**How to sort and look up a pasted list with the Common Room prospect skill**

These are the opening moves that the prospect skill in the Common Room plugin gives Claude in List Mode, the mode for qualifying emails, LinkedIn URLs or domains supplied by a seller.

*First, find an identifier.* Each row needs one: an email, a LinkedIn URL or a domain. Rows that have none are reported to the seller. Claude is told never to guess an email or a domain from a name.

*Next, separate known from new.* Every row is checked with `commonroom_list_objects`. Contacts are looked up by email and organizations by domain. A record that is already in Common Room keeps its scores, owner, segments and signals.

*Then, query Prospector for the new domains.* The object type is `ProspectorCompany`, which represents companies not yet in Common Room. Filter on `groupWebsite` with the `eq` operator set to the domain. The match has to be exact, since `like` returns unrelated companies. Request these seven fields:

- `description`
- `employees`
- `revenueRange`
- `subIndustry`
- `technologies`
- `location`
- `primaryWebsite`

*Group the domains.* One query can carry up to 25 domains, written as an `or` group of `eq` clauses.

*Finally, reconnect results to rows.* Use the `primaryWebsite` value on each result to match it back to the row in the seller's list.